One million input tokens plus one million output tokens come to $60 on Claude Fable 5.1, Claude Mythos 5.1, Claude Fable 5 or Claude Mythos 5, at $10 and $50 respectively. The newest release handles the same volume for $48, made up of $8 for input and $40 for output. In batch, the total drops from $30 ($5 plus $25) on Claude Fable 5.1 to $24 ($4 plus $20) on its successor, Claude Fable 5.2. The $8 / $40 standard rate also applies to Claude Mythos 5.2.